A museum's audio-guide team drafts exhibit narration with Claude Opus 5 on the Claude API. Their organization has a legacy zero data retention (Legacy ZDR) arrangement. After a developer points the script at `claude-fable-5-2`, every call comes back as a 400 `invalid_request_error`, even a one-line test prompt.

The request body isn't at fault. Claude Fable 5.2 requires 30-day data retention, and on the Claude API it rejects requests from an organization or workspace without it. Claude Opus 5 is available under Legacy ZDR, which is why the old script worked. Claude Fable 5.2 isn't available under that arrangement unless Anthropic expressly authorizes it.

The team has two ways forward: enable 30-day retention for the workspace, or confirm eligibility with their Anthropic account team. Either step belongs at the start of the migration, ahead of any code changes.